# Design note: the protective checks in Claude Code that a variable can remove

Four Claude Code environment variables each remove one protective check when set to `1`. This note records what each check guards, what is lost without it, and where the variable must be set.

| Variable | Check that it removes | Minimum version |
|---|---|---|
| `CLAUDE_CODE_DISABLE_POWERSHELL_CMD_RM_DENY` | The PowerShell tool's denial of the `cmd` built-ins `rd`, `rmdir`, `del`, and `erase` on a system path, such as a drive root or the home directory | v2.1.283 |
| `CLAUDE_CODE_DISABLE_SUBSTITUTION_RM_PROMPT` | The critical-path check on a recursive `rm` whose target is nothing but command-substitution output, such as `rm -rf "$(cat target.txt)"` | v2.1.281 |
| `CLAUDE_CODE_DISABLE_ULTRAREVIEW_TRUST_CHECK` | The `Error: Workspace not trusted` exit of `claude ultrareview` with no terminal or with `CI=true` | v2.1.309 |
| `CLAUDE_CODE_DISABLE_STREAM_DAMAGE_CHECK` | The failure of a streamed response when a stream event's name is damaged or missing | v2.1.337 |

**Placement.** The first three belong in the environment that launches Claude Code. A settings file's `env` block is ignored for the PowerShell variable and for the `rm` variable, and the ultrareview variable is also meant for the launch environment and not an `env` block.

**Scope.** The `rm` variable is narrow, since the other critical-path checks continue to run. The ultrareview variable doesn't stop `claude ultrareview` from asking when it can, but its reach grew in v2.1.314, from which it also skips the trust check in `/ultrareview` and `/code-review ultra`. Use it only where every review begins in a folder that you trust.

**Risk.** With the stream check off, a tool call can run on incomplete input.